**Q: Changing the plugin list on a Claude Tag Bundle is just a config tweak, right? I was going to run it while people are busy using Claude in Slack.**

It has more effect than that, in two ways. First, plugins execute code. Once you add one to a Bundle, the object that gives Claude tools in Slack, its hooks and MCP servers run in the sessions that use that Bundle. Second, the update itself can disrupt work in progress: it can end a session that's running in a channel that uses the Bundle and start a fresh session to replace it. Both effects apply to plugin updates made through the Claude Tag API, which is in beta for Claude Enterprise organizations only.